**Build log: four entries from a high-volume order-tracking agent on the Claude API**

The team followed the starting sequence suggested for high-volume agents on Claude Platform: prompt caching, tool search, context editing, and then programmatic tool calling.

**Entry 1, six tools.** Prompt caching on the tool definitions went in with the first version, as the sequence recommends. A cache write is priced 25 percent above base input, and the markup pays back on the second request that hits the cache.

**Entry 2, fourteen tools.** The toolset passed the threshold of 10 or more tools, so we added tool search, which loads definitions only when Claude asks for them. Noticeable baseline context usage would have been reason enough even without the count. Looking up a tool takes Claude one extra turn. We accepted that small latency because a typical turn needs few of the fourteen tools, and baseline context usage drops by a large amount.

**Entry 3, longer sessions.** Bulk investigations now leave hundreds of `tool_result` blocks in a conversation. A shipment status fetched near the start is irrelevant by the end. That is the trigger for step three, context editing, which clears old results out of the history.

**Entry 4, a repeating pattern.** Transcripts keep showing the same run of small calls: fetch the order, fetch the carrier, fetch the tracking events. Chains like this could run as a single batch, which is the signal for step four. We are evaluating programmatic tool calling, in which Claude writes one script covering the whole chain and Anthropic's code execution sandbox runs it.